# Decision guide: is an Enterprise Frontier Safeguards feature approved for this profile?

Enterprise Frontier Safeguards is a program under which Anthropic approves the entity that a user profile represents and may approve any of the program's features. In the User Profiles API, where a profile is the record of one end customer of a platform, the `UserProfileEfsProgram` object reports this standing through two fields: `status` and `features`. Check them in order.

**First, what does `status` say?** This field, of type `UserProfileProgramStatus`, holds Anthropic's decision on the entity.

- `pending`: the decision is still awaited.
- `active`: Anthropic has approved the entity for the program.
- `rejected`: Anthropic has declined the entity or has removed it from the program.

**If it is `active`, are you done?** No. That value does not mean any particular feature is approved. Go on to `features` and read the one you need.

**Which key do you look up?** `features` is a map of `UserProfileEfsFeature` objects, each describing one feature of the program.

- `data_retention_exemption` covers use of models that normally require data retention, without the data being retained.
- `cmek` covers customer-managed encryption keys.
- `storage` covers customer-owned storage.

**The key is present. Is the feature approved?** Presence alone does not settle it. Every feature that your organization may read has a key, approved or not, so read the feature object itself.

**The key is absent. Is the feature off?** You cannot conclude that. A missing key does not mean the feature is inactive.

**The map has a key you have never seen.** Ignore it, since Anthropic may add features.